**I'd like workflow runs in Claude Managed Agents to use only agents we've already saved, nothing improvised. Is there a switch for that, and any catch?**

The switch is the optional `inline_agents` field in the workflows configuration. Each workflow run follows a plan, a program that the agent writes, and this field controls whether that plan can define inline agents, which are agents that the plan defines itself and that are not saved. It defaults to enabled, so you have to disable it explicitly.

The catch is that once `inline_agents` is disabled, `predefined_agents` must name at least one agent. That array lists the saved agents that a run's plan can use, so a null or empty list does not meet the requirement.